**Q: My JWT passed validation and I have the claims dict. What do I hand back to the MCP Python SDK?**

Return an `AccessToken` (from `mcp.server.auth.provider`) from `verify_token`. The Model Context Protocol (MCP) authorization guide's Python example fills it from the verified claims:

```python
scope = claims.get("scope")

return AccessToken(
    token=token,
    client_id=claims.get("client_id") or claims.get("azp") or "",
    scopes=scope.split() if isinstance(scope, str) else [],
    expires_at=int(claims["exp"]),
    resource=MCP_SERVER_URL,
    subject=claims.get("sub"),
    claims=claims,
)
```

The client ID falls back from `client_id` to `azp` to an empty string. A string `scope` claim is split into a list, and anything else gives an empty list. `resource` is set to `MCP_SERVER_URL`, the URL clients connect to, on the basis that `jwt.decode` has already checked that the token's audience is this server.